**What's a "client assertion"? I thought the refresh token alone would be enough.**

*Asked by someone wiring up Claude Linked billing for the first time.*

The refresh token isn't sufficient by itself. A refresh request in Claude Platform Linked billing (Claude Platform OAuth, beta) also carries your app's client authentication, which has two parts: the app's `client_id` and a client assertion. The assertion is a JWT that your identity provider issues for your app's **Expected audience**, and you set it up as the app's client authentication. Anthropic's refresh samples load it either from the `CLIENT_ASSERTION` shell variable or from a file whose path is in the `CLIENT_ASSERTION_FILE` environment variable, as in this Python:

```python
import os
from pathlib import Path

assertion_file = Path(os.environ["CLIENT_ASSERTION_FILE"])
client_assertion = assertion_file.read_text().strip()
```